**Controlled chaos in the algorithmic-art skill: what does it suggest building with?**

It names three things to consider. When the algorithmic philosophy, the written aesthetic vision that guides the code, is about controlled chaos, Anthropic's algorithmic-art skill suggests that Claude consider using random variation within strict boundaries, bifurcation and phase transitions, and order emerging from disorder.

Controlled chaos is one of three example themes for which the skill gives such suggestions, alongside organic emergence and mathematical beauty. The skill, part of the anthropics/skills repository on GitHub, presents these as ways to express a philosophy through p5.js code, and it says the algorithm flows from the philosophy instead of from a menu of options.